During testing of a transcript export script, a QA engineer notices that some user messages contain a blank piece of text. She is about to file a data-loss bug against the colleague who wrote the parser.

First she should check for a flag on the block. The transcripts come from Anthropic's Compliance API endpoint for remote sessions, which are Cowork sessions running in Anthropic-managed cloud environments:

```
GET /v1/compliance/apps/sessions/remote/{claude_remote_session_id}/messages
```

Claude's apps add some notes for the assistant to a user's message without showing them to the user. This endpoint withholds some of those notes: such a `text` block is returned empty with `added_as_context: true`. An empty `text` block carrying that flag is a withheld note, so the parser did not drop it. The withholding does not cover everything the apps add, since other added text is returned in full.